**`server.azureWorkloadIdentity` on Azure Kubernetes Service**

`server.azureWorkloadIdentity` is the extra chart value that a self-hosted Claude Managed Agents server needs on Azure Kubernetes Service, where you set it to `true` to use workload identity. It comes on top of the setup that every cloud shares on Kubernetes: create a service account with your cloud's workload identity annotation, and set `server.serviceAccountName` to that account's name. To find the annotation, look in the chart's `values.yaml`.